**Why the Month view matches the full Operations page**

For the Month view always to equal the full Operations page, both pages have to treat conflicting stop records alike. Step 4 of the daily-production-report skill has the full page hold out minutes when a stop's duration and its timestamps disagree. Those minutes are held out on the second page too, and readers find the conflict noted under each table and on the stop's own row. That second page is the short Operations page of the morning-plant-pulse skill in the Claude for Manufacturing plugin.